A sales-operations administrator exports a Slides deck and notices that the archive lacks the app that displays it. He suspects a broken download.

The Compliance API's Download Code Artifact Content endpoint, with `multi_file_format=zip`, can leave such files out. Some Artifacts are made from an Artifact type, which is itself an Artifact and holds files shared by everything made from it, such as the app that displays every Slides deck. Those shared files can be omitted when an organization other than the Artifact's owns the type, as Anthropic does for its built-in types, or when the type has access rules the API does not recognize. Any other file that the version points to in another Artifact can also be left out.

He can confirm this in the archive's index, `files.json`, where each `omitted_files` entry gives `original_path`, `sha256`, `size_bytes` and `mime_type`.